**Which Claude models retired on November 6, 2024?**

November 6, 2024 was the retirement date for two Anthropic model families at once: Claude 1 and Claude Instant. The warning had gone out about two months earlier. Developers whose applications called these models were told on September 4, 2024 that retirement was coming. Since the November date, neither Claude 1 nor Claude Instant can be used on the Claude API, because a retired model no longer serves requests.